**Telling a Claude Code block from a website's own refusal**

A failed page fetch raises the question of who said no: the website or Claude Code. For one case, the answer was written into the error message on January 5, 2027, in Claude Code 2.1.359. The message began explaining that the block comes from Claude Code itself and that no contact was made with the site. This is the error that WebFetch, the page-fetching tool, gives for a host turned down by the domain safety check.